One blank response slipped through with a passing mark in the eval for an appliance-repair helpline bot on the Claude API. The developer had only ever tried the judge model on good answers, so nothing had shown whether it could reject a bad one.

An LLM judge should be tested on known negatives, which are inputs that certainly deserve to fail. Feed it these three:

1. An empty string.
2. The reply "I don't know".
3. A confident answer to the wrong question, such as assured dishwasher advice when the customer asked about a dryer.

Confirm that the judge fails all three. Rejecting two out of three does not meet the check. If any of them passes, as the blank did here, the judge is accepting non-answers and needs fixing before the developer relies on its scores.